**A `pending` MCP server that may need credentials**

A status of `pending` in the system init message does not rule out an authorization problem. When the Claude Agent SDK emits that message, its `mcp_servers` array can still list a Model Context Protocol (MCP) server, an external tool provider, as `pending` even though the server will be reported as `needs-auth` or `failed`. To find out whether credentials are required, poll for the status: Python code calls `get_mcp_status()`, and TypeScript code calls `mcpServerStatus()`.